The `bar-prep-questions` skill in the Law Student plugin of Anthropic's claude-for-legal repository groups several states under non-UBE state-specific exams, meaning exams other than the Uniform Bar Exam. It notes that Louisiana runs a civil-law exam that shares almost nothing with the UBE. It also says that Florida, Virginia and several other states keep state-specific essay days, either alongside the MEE (one of the traditional UBE's three parts, with the MBE and MPT) or instead of it.